A negative figure shown as (123) instead of -123, a header such as "Revenue ($mm)" that states its units, amounts in `$#,##0` format, and a year stored as the text string "2024" rather than appearing as "2,024" all follow one set of required rules for financial models. Units in currency headers are marked as always necessary. The rules are part of the `xlsx` skill used by the Excel demo agent in Anthropic's claude-agent-sdk-demos repository.